**`usage.iterations` reports tokens, not charges**

`usage.iterations` lists token counts for a declined attempt in every case, whether the attempt is billed or not. The array belongs to responses from server-side fallback, the beta Claude API feature that retries a refusal on another model. An entry with input tokens on it therefore shows what the attempt processed and says nothing final about cost. For an attempt that declined before any output, billing applies only in the billed categories, and the category is given by `trigger.category` on the following `fallback` block.